**Q: Is Claude Managed Agents generally available yet? I'm writing raw HTTP calls and want to know whether I need a beta flag.**

Claude Managed Agents is in beta, not general availability. Its beta header value is `managed-agents-2026-04-01`, so that is the identifier to use when your requests declare the beta:

```text
managed-agents-2026-04-01
```

The beta status also shows in the Python SDK. An agent (the bundle of model, system prompt, tools, MCP servers, and skills) is created through the `beta` namespace, with `client.beta.agents.create`. Copy the header value exactly, including the date suffix `2026-04-01`.